A site reliability engineer bumps a caching server to a newer version and later hears that its vendor rewrote the terms at some point. The `oss-review` skill in the ip-legal plugin of Anthropic's claude-for-legal repository looks for exactly this, as one of four kinds of packages Claude is told to flag.

Packages that changed license recently, with Redis, MongoDB, Elastic and HashiCorp as the named examples, call for confirming that the pinned version is under the license the team thinks it is. Dual-licensed packages raise the question of which license the team is using, since the choice may change obligations. Deprecated packages are no longer maintained, so the question is whether a supported replacement exists. The fourth kind has a permissive top-level license but a copyleft dependency somewhere in its own tree. To check one library:

```
/ip-legal:oss-review redis
```